The servers behind a ski-resort snow-report service come and go with the season. Their developer wants Claude API access limited to those machines, and he asks which address gets checked and whether his provisioning scripts can keep things current.

IP allowlisting (beta) is the Claude Platform feature that fits. For every request that the allowlist covers, Anthropic takes the request's public IP address, compares it with the organization's list of IP ranges, and denies the request if the address isn't allowed. He should therefore list the addresses that traffic leaves his network from, not private ranges such as `10.0.0.0/8`.

A single list applies to the entire organization. An organization admin or owner creates it in settings. Afterward, his own systems can change the list through the Admin API as servers are added or retired.